**Q: Tunnel certificates in the Claude API: which endpoints exist, and what's their status?**

There are four, all nested under a tunnel's `certificates` path, and the Claude API beta reference marks every one of them Deprecated.

```
POST /v1/organizations/tunnels/{tunnel_id}/certificates
GET  /v1/organizations/tunnels/{tunnel_id}/certificates
GET  /v1/organizations/tunnels/{tunnel_id}/certificates/{certificate_id}
POST /v1/organizations/tunnels/{tunnel_id}/certificates/{certificate_id}/archive
```

The first is Create Tunnel Certificate and the second is List Tunnel Certificates; they share a path and differ only in method. Get Tunnel Certificate fetches a single certificate by its `certificate_id`, and Archive Tunnel Certificate is a POST to that certificate's `/archive` path. The Deprecated label also applies to the parent tunnel endpoints under `/v1/organizations/tunnels`.